To know the moment grading begins in a Claude Managed Agents (beta) session, and which pass is being graded, a client watches for one event on the session stream. That event names the rubric-scored task through `outcome_id` and gives the pass number in `iteration`. Counting starts from zero, which makes `iteration` 1 the second round. The event's type is `span.outcome_evaluation_start`.